**One tool from first exploration to production maintenance**

Software work begins before any code is written and continues after release. A team first learns the codebase, then plans, implements, ships, and keeps the result running. Those phases are named Discover, Design, Build, Deploy, and Support and scale. The Anthropic coding agent meant to assist in all five of them is Claude Code, so a developer can turn to it when reading unfamiliar code on day one and again when maintaining that code in production.